**I've been putting the session id into `.customToolUseId(...)`, because the result belongs to that session. Is that right? (Java, Claude Managed Agents)**

No. The session id has its own place, as the first argument of `send`. What `.customToolUseId(...)` expects is the id of the `agent.custom_tool_use` event in which the agent asked for your tool. Such an id looks like `"sevt_abc123"`.

```java
client.beta().sessions().events().send(session.id(), EventSendParams.builder()
    .addEvent(BetaManagedAgentsUserCustomToolResultEventParams.builder()
        .customToolUseId("sevt_abc123") // id of the agent.custom_tool_use event
        .addTextContent("Build finished without warnings.")
        .build())
    .build());
```

Whether you send this at all depends on the event's `evaluated_permission`. A call marked `deny` is never run and never answered, so its id is not sent in a result. A call marked `ask` qualifies only once it has been confirmed, which has to happen before the tool runs.